Brewers using a homebrewing supplier's chat helper want to see which article an answer came from. The developer's lookup tool finds matching passages in the shop's knowledge base, and he has been dressing each passage up as a pretend document just to get references into Claude's replies.

Search result content blocks on Claude Platform were made for this pattern, known as retrieval-augmented generation (RAG), where an application retrieves text for the model to answer from. Introduced in beta on July 3, 2025, they let tools return search results with proper source attribution. Claude automatically cited those sources in its responses, matching the citation quality of web search. This eliminated the need for document workarounds in custom knowledge base applications. His tool can return its passages as search result content blocks. The beta header `search-results-2025-06-09` stopped being required on the Claude API and Vertex AI on August 8, 2025.